**Plugin changes that Claude Code can apply by itself**

To find out whether a freshly installed plugin is already active, read the install summary. Claude Code can switch a plugin on in the course of an install made from the `/plugin` interface, and the summary says whether it did so. Reloading can also happen without the user's involvement for one kind of plugin: Claude Code is able to reload a plugin itself when that plugin has a `command` source.